Messages, tool calls, errors and status changes share one stream in a Claude Managed Agents (beta) session, so C# code sorts them by type. Loop with `await foreach` over the open stream's `Enumerate()` and pattern-match on each item's `Value`. For tool calls you also need to know whether the call is allowed, paused for approval or denied. Strings like `"allow"`, `"ask"` and `"deny"` come from `Raw()` on the item's `EvaluatedPermission`, accessed with `?.`.

```csharp
using var stream = await client.Beta.Sessions.Events.WithRawResponse.StreamStreaming(session.ID);
await foreach (var e in stream.Enumerate())
{
    switch (e.Value)
    {
        case BetaManagedAgentsAgentCustomToolUseEvent call:
            Console.WriteLine($"{call.Name}: {e.EvaluatedPermission?.Raw()}");
            break;
    }
}
```